# Walkthrough: a fetched page carried instructions into a Claude agent's history

Suppose an agent on the Claude API fetched a page at turn 6, and at turn 14 an operator notices that the result held injected instructions. The history also holds `thinking` and `redacted_thinking` blocks that the harness replays. Cleaning up costs some of that reasoning, and safety and privacy outrank keeping it.

1. **Neutralize the result.** Swap the content of the turn 6 tool result for a brief note, such as "Content removed." The `tool_result` block itself stays, since the `tool_use` that requested it must have a matching result.
2. **Check compaction.** If a compaction block holds the text, delete that block and continue from a summary you write yourself.
3. **Delete the later thinking.** Every `thinking` and `redacted_thinking` block after the point where the text first appeared goes. Any of them may echo the injected words, and you can neither read nor edit what they contain. Blocks from before the turn 6 result can remain. Had the text sat in `system` or `tools`, all blocks would go.
4. **Audit the actions.** Review each tool call from turns 6 to 14 and reverse whatever needs reversing.

Setting `thinking.block_binding.prefix_mismatch_behavior` to `"drop_block"` cannot replace step 3. That setting keeps requests succeeding, but the blocks survive in your stored history.

Had the fetched text been a secret, or personal data you must delete, you would remove it from each message and summary containing it and from `system` and `tools`, then delete thinking as in step 3. When a harness redacts sent turns as a matter of routine, move the redaction ahead of the first send.